# Working out what to type to run a plugin skill

Aisha is writing onboarding notes for new QA testers and needs the exact text that starts her team's review instructions in Claude Code. The file is `skills/review/SKILL.md` in a plugin called `my-plugin`.

That file is a skill, a set of instructions that can also be run as a command. Claude Code forms a plugin skill's command name as `/<plugin>:<directory>`, so Aisha writes down `/my-plugin:review`.

If the team wants a different word after the colon, it can set `name` in the skill's frontmatter:

```markdown
---
name: check
description: Reviews a pull request for style and test coverage. Use when asked to review code.
---
```

The command then becomes `/my-plugin:check`. Setting `name` replaces only the last segment. The plugin prefix stays, so `my-plugin:` remains part of what testers type.